**Asking Cowork for evidence-backed drafts with no rating**

A manager who wants review drafts that follow the team's framework, cite evidence, build on earlier growth areas and leave the rating open can say all of that in one message to Claude Cowork, after pointing it at the folder of review files:

```
I'm writing quarterly reviews for my reports. For each engineer in my team list, draft the review in our framework with evidence linked for every claim, drawing on their work this quarter and their last review's growth areas. Flag where I need to add my own judgment; do not write the rating.
```